The Salesforce and Microsoft 365 connectors are both included in Anthropic's sales plugin, and both need setup at the organization level. An admin has to enable the connector in Claude before people can sign in. For Salesforce, that setup includes setting up the organization's Salesforce app. Once connected, the plugin's skills use these two the same way as any other tool in their category.